**Matching a traveler's questions to what the Borders plugin offers**

A person planning a trip across a border, or through an airport, may have several different questions about delays. Borders, a plugin made by system operator and listed in the Claude marketplace on claude.com, addresses four of them, according to its listing.

| The traveler's question | What the Borders listing says it provides |
|---|---|
| How long is the wait at this moment? | Border and airport waits now |
| What are waits normally like? | The usual week |
| What time should the trip start? | When to leave |
| Which border point should be used? | Which crossing to take |

Someone about to set out is asking the first question, because it concerns present conditions. A traveler looking at a typical pattern rather than today's line is asking the second, which the listing calls "the usual week". The third and fourth questions move from wait times to decisions. One fixes the departure time, and the other picks among crossings, meaning the points where a border can be passed.

To identify the plugin in the marketplace, look for the name Borders, the maker credit "Made by system operator" and the mark "Anthropic verified", which the entry displays alongside its one-line description.